**Reviewing a teammate's change request to prepare a Key Vault key for Claude. What does this `set-attributes` call alter on the key?**

```bash
az keyvault key set-attributes \
  --vault-name <your-vault-name> \
  --name <your-key-name> \
  --ops wrapKey unwrapKey \
  --tags anthropic-org-<ORGANIZATION_UUID>=true
```

That command, run in the Azure CLI or Cloud Shell, readies an existing key for use as a Claude customer-managed encryption key (CMEK). It changes two things. The key's permitted operations are cut down to `wrapKey` and `unwrapKey`. The current version's tags are also overwritten, so anything not listed in `--tags` is lost. To keep a tag such as `owner=infra`, repeat it as `name=value`:

```bash
--tags anthropic-org-<ORGANIZATION_UUID>=true owner=infra
```

Check that `<ORGANIZATION_UUID>` is the Anthropic organization ID in lowercase. If the vault's network default action is `"Deny"`, the command must run from an address the vault allows.